A problem may require matrices with controlled commutators while the tool at hand produces generic vectors. The gap can be bridged by projecting onto `span(v_i)` along a complementary hyperplane, which gives the rank-1 idempotent `A_i = v_i w_i^T`. Genericity of the vectors then becomes a statement about commutators, since `[A_i, A_j] = 0` exactly when a specific determinant vanishes. The math-olympiad skill, in the GitHub repository anthropics/claude-plugins-official, describes this in `known_constructions.md` under the label "Rank-1 from vectors".